Content on a freelance designer's client site spills off the edge of smaller screens. She suspects hard-coded pixel sizes but doesn't know which lines are at fault or what should replace them.

The example dashboard refactor in Anthropic's article "Build responsive web layouts" showed Claude Code, a command-line tool, handling both questions. In the audit step, it scanned `layout.css` for fixed-width styles and layout patterns that cause overflow on smaller screens. It found 3 specific issues and reported them with line numbers and recommendations.

In the fix step, it updated the CSS by replacing the fixed widths with responsive alternatives: `max-width`, flex basis, and `grid-template-columns` with `auto-fit`. It also added media queries, which are rules that override styles at a given viewport width, for breakpoint-specific adjustments. The audit came first and was followed by what the article calls targeted fixes.